**Q: A few of our PCs have version 0.1.60 of the Claude Science desktop app. Once the old signing certificate expires, Windows will consider those copies unsigned, right?**

A: No. Windows still treats versions of the Claude Science desktop app signed with the certificate used through version 0.1.60 as validly signed after that certificate expires. Each signature carries a trusted timestamp, which is why it stays valid. If you allow by SHA-1 thumbprint, keep the older one, `0D7581D2C51C59DF686C3000C70BF543F9F6C6CB`, on your list alongside the newer one until every PC runs version 0.1.61 or later.

A valid signature is separate from access. Access to the standalone app ended December 16, 2026 (January 8, 2027 for Enterprise), and Claude Science is now in Claude.